**Q: I'm new to Claude and I use an iPhone. Did Anthropic ever release an app for it, and where was it offered?**

It did. In its notice about the Consumer Terms of Service changes that took effect on May 1, 2024, Anthropic announced that Claude was available as an iOS app and that users could get it through the Apple App Store. Anthropic pitched the app as putting the power of AI in your pocket. The same notice explained that the revised terms clarified how to pay for and manage a consumer subscription, such as Claude Pro, when it was purchased via an app.